# Design note: a status panel for Claude API dreams

This note describes a small panel that tracks dreams, the asynchronous Claude API jobs created through the beta endpoint `POST /v1/dreams` (header `anthropic-beta: dreaming-2026-04-21`) to reorganize a memory store from past sessions.

**Rows and order.** Each row is keyed by the dream's `id` (`drm_...`); the object's `type` is `"dream"`. Lists of dreams arrive sorted by `created_at`, newest first, and the panel keeps that order.

**Times.** `created_at`, `ended_at`, and `archived_at` are RFC 3339 strings. Duration is shown only when `ended_at` is set, because it is `null` while a dream is `pending` or `running`. An "archived" label appears when `archived_at` is not `null`.

**Live view.** A dream runs in a session whose ID is in `session_id`. The panel streams that session's events to show what the dream reads and writes, and disables the view while `session_id` is `null`, which means the session hasn't started.

**Failures.** `error` is populated only when `status` is `failed`. The panel shows `type`, a code such as `timeout` or `internal_error`, beside the human-readable `message`.

```python
def to_row(dream: dict) -> dict:
    error = dream["error"]
    return {
        "id": dream["id"],
        "status": dream["status"],
        "ended": dream["ended_at"],
        "can_watch": dream["session_id"] is not None,
        "problem": f'{error["type"]}: {error["message"]}' if error else None,
    }
```

**Isolation.** All field access goes through this one Python function. The Dreams API is in research preview, so its request and response shapes are volatile and may change without the deprecation period that applies to stable endpoints. A single mapping point limits the edits that such a change would need.